An advisor who has written an email to a client and wants it looked over before it goes out could ask: "Review this client email for compliance issues before I send it." The Claude marketplace uses this prompt to illustrate a use called Compliance Check, which is part of the Financial Advisors plugin that works with Claude and Claude Code.